Which endpoint type does your Google Cloud application use? The answer matters when its Messages API code leaves Claude Opus 4.1, 4.5, or 4.6 for Claude Opus 5.6, because either of two types is needed: multi-region or global. An application on any other type has to switch as part of the migration. This condition is attached to calls made through Claude Models on Google Cloud (Google managed).